**Fetching several PDFs at once and discarding failures**

Apple's four quarterly statements are downloaded concurrently in the Claude Cookbook's Python recipe on Claude Haiku 5.5 sub-agents. The call `executor.map(download_pdf, pdf_urls, [folder] * len(pdf_urls))` on a `ThreadPoolExecutor` pairs every URL with the same target folder. A response whose status is not 200 prints a failure message and produces `None`, so those values are removed from `pdf_paths` after the downloads finish. This behavior comes from `download_pdf`:

```python
def download_pdf(url, folder):
    response = requests.get(url, timeout=60)
    if response.status_code == 200:
        file_name = os.path.join(folder, url.split("/")[-1])
        with open(file_name, "wb") as file:
            file.write(response.content)
        return file_name
    else:
        print(f"Failed to download PDF from {url}")
        return None
```